Lookups such as a site's weather or a permit's state spend most of their time waiting on another system. Run in sequence, those waits add up, while one thread per call lets them overlap. Concurrency usually suits calls that only read data and are independent, whereas sequential execution might be better for ordered or data-changing tools. For Claude's tool calls from the Messages API, Python code maps `run_tool`, which executes one call and returns its result, over `calls`, the response's `tool_use` blocks, using `ThreadPoolExecutor`:

```python
with ThreadPoolExecutor() as pool:
    results = list(pool.map(run_tool, calls))
```